In the enterprise risk tier assessment for Agent Skills, network access patterns and hardcoded credentials share the High concern level. A network access pattern is a URL, an API endpoint, or a `fetch`, `curl` or `requests` call, and it is a potential data exfiltration vector, meaning a route by which data could be sent out. A hardcoded credential is an API key, token or password placed in Skill files or scripts, where the secret is exposed in Git history and in the context window.